Version 0.1.0 of the Anthropic C# SDK, released on 2025-10-27, added support for the model ID `claude-opus-4-1-20250805` and for Claude Sonnet 4.5 together with context management features. Support for Agent Skills was part of the same release. Version 0.1.0 also removed older deprecated models. Claude Opus 4.1 was itself marked as deprecated later, in version 12.26.0 (2026-06-05).